A furniture maker's spring-cleaning script removes teams that nobody uses from its Claude Enterprise organization. Most disappear, but three answer with a 400 on every run, although the Enterprise Admin API key carries `write:rbac_groups`.

Those three are probably groups with `source_type: "scim"`, meaning the company's identity provider provisioned them. The identity provider owns such a group, so the Admin API rejects three kinds of change with a 400: renaming it, deleting it, and changing its membership. Retrying doesn't help, and the key's scope isn't the cause.

The script should read each group first, which needs `read:rbac_groups`, and send `DELETE /v1/organizations/rbac_groups/{rbac_group_id}` only for groups whose `source_type` is `"direct"`. Those were created in claude.ai organization settings or through the API. In Python:

```python
import anthropic

client = anthropic.Anthropic()

group = client.beta.organization.rbac_groups.retrieve(
    "rbac_group_01UvWxYzAbCdEfGhIjKlMn"
)
if group.source_type == "scim":
    print(f"skip {group.name}: owned by the identity provider")
```